On the train home, a mobile game developer starts a Claude Code task from his phone and lets it work without approving each step. He also has a recurring job that runs on a schedule, and he wonders who checks the actions in each case.

His phone task is a cloud session in an Anthropic-hosted environment. In auto mode, such a session asks for server-side classifier review, meaning the server checks actions as part of the session's model requests instead of Claude Code sending its own classifier requests. This holds whatever his plan, when he starts the session from the web, the mobile app, or the desktop app with **Cloud** selected.

The recurring job is different. Sessions started by a cloud scheduled task ask the server as Anthropic rolls it out, so his scheduled runs may not ask yet.